**Is there a list anywhere of the environment variables a Zoom Phone integration normally needs?**

Yes. The partner-built Zoom plugin for Claude, in the anthropics/knowledge-work-plugins GitHub repository, has a Zoom Phone skill, and that skill includes a reference of standard `.env` keys at `partner-built/zoom-plugin/skills/phone/references/environment-variables.md`. Its table covers three areas: OAuth credentials (such as `ZOOM_CLIENT_ID` and `ZOOM_CLIENT_SECRET`), webhook signature verification (`ZOOM_WEBHOOK_SECRET` or `WEBHOOK_SECRET_TOKEN`), and Smart Embed settings (`ZOOM_PHONE_SMART_EMBED_URL` and `ZOOM_PHONE_SMART_EMBED_ORIGIN`). Each row says whether the variable is required, recommended or optional, what it is used for, and where to find its value.